Being on Claude Enterprise doesn't guarantee that an organization can screen claude.ai uploads with its AI security server before storage. An organization on a HIPAA-ready Enterprise plan, for instance, is among those that can't. The capability with this restriction is the file check in Inference hooks, which is offered to Enterprise organizations in beta.